**Q: Does the Claude API's artifact analytics endpoint give me artifact counts per user over a month?**

Not as described. The endpoint is Get Artifact Activity:

```
GET /v1/organizations/analytics/artifacts
```

According to the Claude API beta reference, it returns artifact-creation activity for a given day, so its time span is a single day and not a month-long range. The breakdown it offers is by MIME type, the label that identifies a content format, which shows what kinds of artifacts were created in your organization that day. Per-user activity for a given day is a separate endpoint, List User Activity, at `GET /v1/organizations/analytics/users`.